**`version` left off a reference does not mean "always latest"**

`version` identifies which revision of another agent a `predefined_agents` entry refers to in Claude Managed Agents (beta). When the entry omits it, the reference is set to the latest version at that moment, meaning when the listing agent is created or when an update to it includes the list. From then on the reference stays put and doesn't follow versions that the listed agent gains later.